**The main text chunking approaches**

Size-based, structure-based and semantic-based chunking are the three main approaches to splitting documents for a RAG (Retrieval Augmented Generation) pipeline built with the Claude API. Size-based chunking cuts text into strings of equal length. Structure-based chunking follows headers, paragraphs and sections. Semantic-based chunking groups sentences that are related in meaning. Alongside these three, sentence-based chunking, which splits text into sentences and groups them, serves as a practical middle ground.